**One run of reg-feed-watcher, in order**

This walkthrough follows the `reg-feed-watcher` skill from the Regulatory Counsel plugin (regulatory-legal) in anthropics/claude-for-legal. The skill reports what is new since the last check, filtered by the user's materiality threshold and sorted by materiality tier, and optionally takes `--since DATE`. Suppose the watchlist names the FTC, the CFPB and California's CPPA.

**Before the pull.** Step 0 has Claude compare the watchlist and feed configuration with the skill's source catalog. An obvious gap is raised once at the top of the digest, with an offer of suggestions and a pointer to `/regulatory-legal:cold-start-interview --redo` or a direct edit of CLAUDE.md. A category the user has explicitly chosen to skip is noted there and not raised repeatedly.

**The pull.** The two federal agencies are queried at `https://www.federalregister.gov/api/v1/documents` by slug, date range and document type, using `federal-trade-commission` and `consumer-financial-protection-bureau`. The skill describes this API as covering all US federal agencies and returning document type, title, abstract, effective date, citation and, for NPRMs (proposed rules), the comment deadline. The CPPA is RSS only, at cppa.ca.gov/feed. Other listed slugs are `securities-and-exchange-commission`, `labor-department`, `health-and-human-services-department` and `federal-communications-commission`; unlisted regulators are looked up at federalregister.gov/agencies or read by direct RSS.

**Duplicates.** A document found in several tiers is de-duplicated, with the richest source preferred.

**A thin result.** If the CPPA feed returns few or no items, the "No silent supplement" rule tells Claude to report that and stop. The lawyer then chooses among a broader date window, a different feed or MCP, a web search tagged `[web search — verify]`, or stopping.

**After the pull.** The check timestamp is recorded so the next scheduled run starts from there.